After a company rebrand, a marketing technologist has to refresh how presenters look in Zoom webinars. She plans to make new name labels, fix some existing ones, drop old ones and clear out outdated backdrops, all through the API.

The Zoom plugin in Anthropic's knowledge-work-plugins repository carries a granular-scopes reference that lists the granular OAuth scopes, or per-endpoint permission strings, for these calls. According to it, a webinar's branding name tags use a different scope for each action:

- Create: `webinar:write:branding_name_tag`
- Update: `webinar:update:branding_name_tag`
- Delete: `webinar:delete:branding_name_tag`

Deleting a webinar's branding virtual backgrounds is a separate resource with its own scope, `webinar:delete:branding_virtual_background`. All four also have `:admin` and `:master` variants, such as `webinar:update:branding_name_tag:master`. Her list of scopes has four entries: three for name tags and one for the virtual backgrounds.